# Decision Guide: Should Your Claude Application Use Routing?

Routing is a workflow pattern for Claude applications that receive different types of requests. The application categorizes each input before doing anything else, then hands it to a pipeline built for that category. The four questions below describe the conditions under which the pattern works best.

| Question | Routing fits when |
|---|---|
| Do the incoming requests vary? | They fall into distinctly different types. |
| Does the handling vary? | Each type needs a different processing approach. |
| What matters most? | You want to optimize for quality over simplicity. |
| Can you name the categories? | You can clearly define 3-10 meaningful ones. |

## Applying the questions

A tool that writes video scripts for any topic a user supplies meets these conditions. Teaching a programming concept and hyping a surfing clip are different jobs, they need different prompts, and a short list of genres covers the range. An application whose requests all look alike and all get the same treatment does not meet the first two conditions. A team that values the simplest possible build over output quality does not meet the third.

## Two concerns that often come up

*Will the design hold up as the product grows?* Routing is scalable, because a new category is easy to add and the existing categories are not affected by the addition.

*Will several pipelines multiply the bill?* Routing is cost-efficient in that only the processing a request actually needs gets run. Having many pipelines defined does not mean running all of them for each input.